**Testing conditions before a costly or unattended pass**

Launching a full eval means paying for every case, while a pre-pass check uses one at most. That trade matters when a hill-climbing pass for a Claude-powered app will be expensive or will run with nobody watching. One case is sent through, and its errors and latency are set beside those of the baseline run. Worse results mean holding the pass instead of spending the round on it. The `/claude-api hillclimb` workflow names this check the canary.